`set_mode(False)` switches orchestration mode off on a `ModeAgent`, the agent class in the Python example that builds this mode on the Claude API. Orchestration mode is a session-level switch that makes parallel subagent fan-out the default. The example's entry point calls the method between two turns:

```python
agent = ModeAgent(MODEL)
print(agent.turn(task))
agent.set_mode(False)
print(agent.turn("Briefly summarize what you found above, no fan-out needed."))
```

The first turn runs with the mode on, since `mode_on` defaults to `True`. The exit notice travels with the next user turn as a mid-conversation system message, a feature that requires a supporting model and platform.